A customer lookup tool on Priyanka's MCP server accepts either an email address or an account number, and she expressed the choice with `oneOf` at the top of the input schema. One day her logs show a call from Claude Code carrying both fields, which her handler assumed impossible.

The cause is a Claude API rule: `anyOf`, `oneOf`, and `allOf` aren't accepted at the top level of a tool's input schema. To keep such a tool available, Claude Code merges the properties from every branch into a single object. Her server then receives whichever arguments Claude chose.

Priyanka should validate the combination of arguments on the server and reject mixes that make no sense. The merge has two exceptions, where Claude Code skips the tool: it can't produce a schema the API accepts, or feature flag fetching is on and the flags haven't arrived.